**Q: New to Claude Platform on AWS. Do I have to say which workspace I'm using on every single call, even file uploads?**

File uploads, yes, but not every call. The `anthropic-workspace-id` header tells Claude Platform on AWS which workspace a request is aimed at, and it is mandatory for inference and resource requests. Examples include calls to the Messages API, the Models API, the Files API and the Claude Managed Agents endpoints. Admin API requests are the exception and work without the header. With raw HTTP you add the header yourself. The SDK's platform client, which is in beta and is named `AnthropicAWS` in Python, sets it for you from the `ANTHROPIC_AWS_WORKSPACE_ID` environment variable or from a `workspace_id` argument given at creation.